**Q: Two small cases I keep wondering about with the alts-brief skill in Claude for Financial Advisors. What happens when only one platform has a field, and what happens when one platform rounds the NAV?**

A: A field that only one platform returns comes from that platform, and the brief says so, for example "vintage year per Addepar". A platform that answered without the field, or returned it empty, is not treated as a figure to set against the other's.

For rounding, the skill covers a NAV (net asset value) at the same as-of date that agrees across platforms only because one of them rounds it. Claude is told to show each NAV as its platform gave it and to use the unrounded one.